**The `explanation` field in Claude moderation responses**

`explanation` is a field that Anthropic's content moderation prompts ask Claude to include in its JSON reply when a message violates an unsafe category. It states why the message is unsafe. In production on the Claude API, this field supplies user feedback: whenever input is blocked or a response is flagged, the user should receive informative, constructive guidance on the reason for the flag and on how to rephrase appropriately. In Python, with `assessment` holding the parsed JSON:

```python
contains_violation = assessment["violation"]
explanation = assessment.get("explanation") if contains_violation else None
```